Amara has inherited a project-management app from a developer who left. She knows that it mails users at various moments, such as when they register or get invited to a workspace, but she cannot say which of those messages still work.

The `account-email-audit` skill, part of the Proxy Mail QA plugin in the Claude marketplace, addresses this question. It audits every account email an app sends: the sign-up verification and its resend, the password reset, the sign-in code or magic link, the invite, and the email change message. Its method is to trigger each one in the app itself, working with Proxy Mail QA, the plugin's test inbox service. For Amara, that means the resend and the email change, two flows she had not thought to try, are in scope along with the obvious ones.